A spend audit that stops after the first response can leave Claude Enterprise members out, because results may continue on later pages. The risk applies on both sides of a combined workflow: cost rows from the Usage and Cost Analytics API and records from the Spend Limits API. To reach the whole organization, state a `limit` on each list request and keep reading until no page remains. The mechanism that the two APIs share for this is pagination with an opaque cursor.